**Could something on the GitHub side explain why my Claude Tag API repository requests never get past 503, or should I just open a support ticket?**

GitHub is worth checking first. When a `503` on a Bundle's repositories doesn't clear, stop retrying and confirm that no GitHub organization in the Bundle blocks Claude's GitHub App. An IP allowlist is one example of such a block.

If the request adds a repository, also ask your Anthropic account team whether your organization stores data outside the US, since such an organization gets a `503` on every repository it adds. Contact support if neither cause applies. This covers the Claude Tag API beta, which only Claude Enterprise organizations can use.